# Incident review: two tool rules that matched the wrong things

This illustrative review concerns an AI security server for Inference hooks (Claude Enterprise only), which returns allow or deny verdicts on the tool call frames Anthropic sends when Claude produces tool calls.

**Background.** Both rules were modeled on a single captured block for an MCP server tool:

```json
{
  "type": "tool_use",
  "id": "toolu_01GhIjKlMnOpQrStUvWxYzAb",
  "tool_name": "crm_search",
  "input": {
    "query": "accounts renewing in Q4"
  },
  "tool_info": {
    "type": "third_party",
    "toolset_name": "crm",
    "origin": "https://mcp.crm.example.com",
    "verified_origin": true
  }
}
```

**Failure 1.** The allow rule accepted any call named `crm_search`. A different tool with that name passed. Adding `tool_info.type` wouldn't have helped, because another tool can share that value as well. Only an `origin` whose `verified_origin` is `true` confirms a server's address.

**Failure 2.** The deny rule fired only when `toolset_name` was `crm` and `input.query` held a flagged string. A call arrived without the expected `toolset_name` and went through. That field is on only some tools and isn't a stable identifier.

**Root cause.** The protocol fixes the fields, not the values a tool arrives with. Names, `input` fields, and `tool_info` values can vary across Claude products and conversations, and can change over time.

**Actions taken.**

- The allow rule now requires the expected `origin` with `verified_origin` set to `true`.
- The content scan covers all of `input`, however the tool is labeled.
- A single matching value now triggers a denial.
- Calls matching no rule get an explicit verdict.
- Received `tool_name` and `tool_info` values are logged and reviewed regularly.
- A related rule that parsed the date out of `web_search_20250305` now compares `tool_type` exactly. That field, the versioned type of an Anthropic-defined tool, is on every platform tool and some client tools.